A graduate student wrote a program to log whenever someone in her lab's calls starts talking. She registered her handler and added print statements to every method, yet the console stays blank however much people speak.

Her symptom matches a troubleshooting entry in the Windows Meeting SDK guide of the Zoom plugin, a partner-built plugin in Anthropic's knowledge-work-plugins repository. According to that guide, when `SetEvent()` appears to do nothing, the cause is a forgotten Windows message loop. Registration looks like this:

```cpp
audioCtrl->SetEvent(new AudioEventListener());
```

That line hands the SDK a listener, and the SDK calls the listener's methods when events occur; the application does not call them itself. Those calls are callbacks, and the guide lists the Windows message loop as required for callbacks. Her fix is to add the loop to her program, and the guide refers readers to its Windows Message Loop Guide for how.